**Q: Our app lets Claude search the web and fetch pages through the Messages API. I'd love to chart how often it actually does each. Do I have to walk through every content block and count?**

No, the response already has the tallies. Look at `usage.server_tool_use`, a `ServerToolUsage` object that reports the number of server tool requests. It has two counters: `web_search_requests` for the web search tool and `web_fetch_requests` for the web fetch tool. Each defaults to 0, with a minimum of 0.

An illustrative value for a response with two searches and one fetch:

```json
"server_tool_use": {
  "web_fetch_requests": 1,
  "web_search_requests": 2
}
```

The whole `server_tool_use` field can be null, so check for that before reading the counters.